# How to Fill the IAM Gaps in the Long-Horizon Coding Agent Demo

In the archived repository anthropics/riv2025-long-horizon-coding-agent-demo, a CDK stack attaches generated policies to the AWS Bedrock AgentCore execution role. LEARNINGS.md found permissions missing and gives inline policies with `"Effect": "Allow"` as fixes. `<REGION>` is the target region and `<ACCOUNT_ID>` the AWS account number. The README asks anyone adapting the code to review the IAM policies against their own threat model before deploying to an account with real workloads or data.

**Step 1: Cover Bedrock inference profiles.**

```json
"Action": ["bedrock:InvokeModel", "bedrock:InvokeModelWithResponseStream"],
"Resource": [
  "arn:aws:bedrock:*::foundation-model/us.anthropic.*",
  "arn:aws:bedrock:*::foundation-model/anthropic.*",
  "arn:aws:bedrock:*:<ACCOUNT_ID>:inference-profile/*",
  "arn:aws:bedrock:*::foundation-model/*"
]
```

The lasting repair, still needed, is for `infrastructure/lib/claude-code-stack.ts` to use `us.anthropic.*` or a wildcard spanning both prefixes.

**Step 2: Let the execution role write logs.**

```json
"Action": [
  "logs:CreateLogGroup", "logs:CreateLogStream", "logs:PutLogEvents",
  "logs:DescribeLogGroups", "logs:DescribeLogStreams"
],
"Resource": "arn:aws:logs:<REGION>:<ACCOUNT_ID>:log-group:/aws/bedrock-agentcore/*:*"
```

Here the outstanding root fix is adding `logs:*` to `AgentCoreCloudWatchPolicy` in the CDK stack.

**Step 3: Allow session state in SSM.**

```json
"Action": [
  "ssm:PutParameter", "ssm:GetParameter",
  "ssm:GetParameters", "ssm:DeleteParameter"
],
"Resource": "arn:aws:ssm:<REGION>:<ACCOUNT_ID>:parameter/claude-code/*"
```

This step matters because the generated policies lacked `ssm:PutParameter`. Without it, `store_session_state_ssm()` in `bedrock_entrypoint.py` failed silently, and `/claude-code/session-id` and `/claude-code/current-issue` were never written. The agent keeps working in that state, but the issue-poller loses the health-check signal it uses to detect stale sessions.